A marina operator runs a Go service for berth bookings and a Java service for invoices. Both will ask Claude on Amazon Bedrock for customer messages, and the developer has sketched a credential loader for each. Anthropic's Go and Java SDKs already use the default AWS credential provider chain.

In Go, import `github.com/anthropics/anthropic-sdk-go/bedrock` and pass its option to `anthropic.NewClient`:

```go
client := anthropic.NewClient(
	bedrock.WithLoadDefaultConfig(context.Background()),
)
```

In Java, import `com.anthropic.bedrock.backends.BedrockBackend` and set it on the builder:

```java
AnthropicClient client = AnthropicOkHttpClient.builder()
    .backend(BedrockBackend.fromEnv())
    .build();
```

Requests then name a model such as `global.anthropic.claude-opus-4-6-v1` (Claude Opus 4.6). Models numbered 4.6 or lower don't support API version `2026-10-21` on Bedrock, which the latest SDK sends by default, and can return a 400 error. For them, pin the last major SDK version before that API version.